Priya builds an internal tool that has Claude migrate old marketing pages, and her users stare at a spinner for minutes. Her workaround is to scan Claude's replies for phrases like "next I will", which breaks whenever the wording changes.

The task-tracking tools of the Claude Agent SDK give her structured data instead. In a session that has these tools, Claude keeps a written todo list and updates each item's status as it works. Every change arrives in the message stream as a structured tool call, such as `TaskCreate` or `TaskUpdate`, which her application can read to log task activity or to draw its own progress display.

Claude Opus 4.7, Claude Sonnet 4.6, Claude Haiku 4.5 and earlier models have the tools by default (Claude Code v2.1.268 and later). On other models, Priya opts in, for example by setting `CLAUDE_CODE_ENABLE_TODO_TOOLS=1` in the `env` option.